**Halfway through a very long agent run, we want Claude to take on a different persona. Old habit says rewrite the system prompt. Still the best way?**

Rewriting it would reprocess the entire history, since the top-level `system` field precedes all those cached turns. On models that support mid-conversation system messages in the Claude Messages API, `claude-opus-5-6` among them, append a `role: "system"` message describing the persona, and the earlier turns keep coming from the prompt cache. A late policy works the same way, for instance "from now on, write all SQL as parameterized queries" introduced after dozens of turns. The technique also covers per-turn context that needs system-level weight but changes too often for the cached prefix, such as a session deadline or a freshness note.